Speed, reliability and reuse from one iteration to the next are the advantages a script has over reading outputs by eye. So, while grading a skill's test runs, any assertion that code is able to verify should be handled by writing a script and running it. The advice is limited to assertions that can be checked programmatically, and it appears in the grading step of skill-creator, a skill in Anthropic's claude-plugins-official GitHub repository.